**Following a Managed Agents session live on Amazon Bedrock**

To watch what happens in a Claude Managed Agents session on Amazon Bedrock, an application needs two pieces of information: which AWS region to contact and which session to follow. The region selects the host, and the session's ID is a segment of the path that ends in `/events/stream`. The HTTP method is GET.

```
GET https://bedrock.$AWS_REGION.amazonaws.com/anthropic/v1/sessions/$SESSION_ID/events/stream
```

Here `$AWS_REGION` and `$SESSION_ID` stand for the caller's own values. This request is the Stream Events operation, part of the beta Managed Agents API for Amazon Bedrock.